Priya's test harness gives different results on each teammate's laptop. The cause is that Claude picks up external tool servers from people's personal settings, installed plugins and project files, in addition to the ones the harness declares.

In the Python Agent SDK, `ClaudeAgentOptions.mcp_servers` (default `{}`) declares MCP (Model Context Protocol) servers, as either a dict of server configurations or a path to a config file. Adding `strict_mcp_config=True` makes the session use the servers passed in `mcp_servers` and ignore project `.mcp.json`, user settings, plugin-provided MCP servers, and claude.ai connectors. The option defaults to `False` and maps to the CLI flag `--strict-mcp-config`.

```python
from claude_agent_sdk import ClaudeAgentOptions

options = ClaudeAgentOptions(
    mcp_servers="harness/servers.json",
    strict_mcp_config=True,
)
```

With both set, Priya's teammates stop pulling in servers from those four places.